The Unreal architecture page of the Meeting SDK skill, part of the partner-built Zoom plugin for Claude in the anthropics/knowledge-work-plugins GitHub repository, lays out a layer model for a Zoom Meeting SDK integration in Unreal. It names four layers. First is the Unreal game/app layer, made of C++ and Blueprint graphs. Second is the Unreal wrapper layer, which handles method adaptation for Blueprint/C++. Third is the core Meeting SDK layer, which sets the native behavior baseline. The fourth is a backend signature/token service.